**Why concurrent Claude subagents can raise the bill**

*Question:* My subagents all start with the same long prompt and fire simultaneously. I figured prompt caching would make the extras nearly free, and that my cost limit covered just the main agent. Correct?

**Answer:** Neither assumption holds. Each subagent is a separate Claude API request that reads its own context, so running several can add cost. Prompt caching doesn't rescue a simultaneous launch, because requests sent at the same moment don't share a cache. On the limit, apply it to the whole configuration, meaning the main agent and the subagents together. Add up what all of them cost per task and compare that total with your limit before keeping the concurrent design.